**Q: I'm fairly new to letting an AI agent handle my deployments, and I've been reading about CMO Studio. As I understand it, the agent does the work, but deleting things is my call. Have I got that right?**

Yes, that matches how the plugin is described. The Claude marketplace listing for CMO Studio puts it in one sentence: "The agent does the work over MCP, you approve the deletes." MCP is the protocol over which the agent works with the service. The agent can be Claude Code, Cursor or any AI agent, according to the listing, and the services on offer are hosting, Postgres databases, file storage and transactional email. Deletes are the action that the listing names as yours to approve.